# Value format for `inferenceCustomHeaders`, `otlpHeaders`, `otlpResourceAttributes` and `bootstrapHeaders`

`inferenceCustomHeaders`, `otlpHeaders`, `otlpResourceAttributes` and `bootstrapHeaders` are Claude Desktop configuration keys that hold name and value pairs, written as a JSON object:

```json
{"Name": "value"}
```

Claude Desktop v1.40609.0 (2026-08-27) deprecated two other ways of writing them: a `"Name=value,…"` string and a `["Name: value", …]` list. Both were accepted until October 7, 2026, 12:00 PM Pacific Time. After that cut-off a string or list value is rejected as malformed, and no headers, or no resource attributes, are sent.